Going from no analytics to working tracking code follows a set sequence: justify the work, model the product, audit existing tracking, design a plan, produce an implementation guide, then implement. The Product Tracking Skills plugin maps each stage to a command, in order `/product-tracking-business-case`, `/product-tracking-model-product`, `/product-tracking-audit-current-tracking`, `/product-tracking-design-tracking-plan`, `/product-tracking-generate-implementation-guide` and `/product-tracking-implement-tracking`. Changes after that point are handled by `/product-tracking-instrument-new-feature`.